Claude Opus 5.6 works with the browser and computer use SDK toolsets on most platforms but not all. The toolsets are beta Python and TypeScript classes through which Claude operates a browser or a desktop. Support for this model covers the Claude API, Claude Platform on AWS, Claude Models on Google Cloud (Anthropic managed and Google managed) and Microsoft Foundry (hosted on Anthropic). Amazon Bedrock and Microsoft Foundry (hosted on Azure) do not list Claude Opus 5.6 for the toolsets.